**In `anthropic_beta_agent`, I was about to list per-tool settings as objects with a name field. Right track?**

Not quite: in the beta Anthropic Terraform provider the tool name is the key of each entry. The `agent_toolset_20260401` entry of `tools` holds a `default_config` plus a `configs` list, and every item in that list is keyed by the tool it configures:

```hcl
resource "anthropic_beta_agent" "helper" {
  name  = "Repo Helper"
  model = { id = "claude-opus-5-6" }
  tools = [{
    agent_toolset_20260401 = {
      default_config = { permission_policy = { auto = {} } }
      configs = [
        { web_fetch = { enabled = false } },
        { web_search = { enabled = false } },
      ]
    }
  }]
}
```

This agent has web fetch and web search switched off. Notice too that `model` is an object with an `id`. Under the `auto` policy shown, a call can pause until your client approves or denies it.